Errors that show up once an Agent Skill for Claude Platform is used on a Unix system can come from a single character in its file paths. A reference written as `reference\guide.md` breaks there, while `reference/guide.md` works on every platform. The author's own operating system makes no difference to the rule, so someone writing on Windows should still type forward slashes throughout. The portable form is the Unix-style path.